Some work in a project should happen the same way every time: a rule gets enforced, or a routine step gets automated. For that kind of need, the hooks-patterns reference of the claude-automation-recommender skill (part of the claude-code-setup plugin) points to a mechanism that fires a command by itself whenever a given Claude Code event occurs. The mechanism is the hook, and the reference considers it ideal for consistent enforcement and automation.